Product photos and PDF spec sheets are what a kitchenware wholesaler's buyers hand to Cowork all day. A developer hopes to rebuild a lost photo folder by extracting those files from past conversations.

Compliance API session transcripts for Claude Enterprise cannot serve as that backup, because they never return raw file bytes. What appears instead depends on where the session ran. In a local session, on a user's machine, each image, PDF or other binary or structured block is replaced by a placeholder `text` block such as `[image content not shown]`, with `truncated` set to `true`. In a remote session, in the cloud, non-text blocks are omitted entirely and leave no placeholder.

A local transcript can thus show where a photo was shared, while the photos themselves must be restored from somewhere else.